Version 1.0 of Anthropic's Python SDK removed `compaction_control`, the parameter that let a tool runner summarize a Claude API conversation on the client. In v1.0 and later, the Python tool runner does not support it. The replacement is server-side compaction at a token threshold, which still works with the tool runner: pass the `compact_20260112` edit in the request's `context_management` parameter, and compaction happens on Anthropic's servers.